**`Unable to verify if domain example.com is safe to fetch`**

```text
Unable to verify if domain example.com is safe to fetch. This may be due to network restrictions or enterprise security policies blocking claude.ai.
```

Claude Code's WebFetch tool returns this message when its domain safety check request to `api.anthropic.com` failed, timed out, or got an error status other than the rate-limit one. The page isn't fetched. If your network blocks `api.anthropic.com`, there are two fixes: allowlist that domain, or skip the check with `skipWebFetchPreflight: true` in settings.